`CMA_INFERENCE__CREDENTIALS__SUPPLIER` is the environment variable for `inference.credentials.supplier`, which a self-hosted Claude Managed Agents server requires when `inference.provider` is `gateway`. It has no default. The value selects where the credential for the model gateway comes from:

- `env`: one long-lived key.
- `oauth_exchange`: short-lived tokens.
- `azure`: Microsoft Entra ID tokens issued to the server's own Azure identity.

```yaml
inference:
  provider: gateway
  credentials:
    supplier: oauth_exchange
```